Workshop facilitators at a leadership training firm split attendees into small groups, and the firm's engineer wants the surrounding web app to know when those group sessions are running, winding down or finished. The meetings run inside the Zoom Meeting SDK Web Client View, a full-page Zoom interface controlled through the `ZoomMtg` global singleton.

The event to listen for is `onRoomStatusChange`, which reports breakout room status. As documented in the Client View skill of the Zoom plugin for Claude, it is registered through `ZoomMtg.inMeetingServiceListener`, and the status codes are numeric: 2 means InProgress, 3 means Closing and 4 means Closed.

```javascript
ZoomMtg.inMeetingServiceListener('onRoomStatusChange', (data) => {
  // status: 2=InProgress, 3=Closing, 4=Closed
  console.log('Breakout room status:', data);
});
```

With that mapping, a 3 tells the engineer that the rooms are closing, and a 4 tells him that they have closed.